**Where the Claude Security plugin runs**

The Claude Security plugin for Claude Code runs on a paid plan, the Claude API, Amazon Bedrock, Google Cloud's Agent Platform, or Microsoft Foundry. The Pro plan has an extra step: dynamic workflows must be turned on in `/config` before the plugin is used. Pull request review, in beta, is narrower, because the plugin's GitHub Action can't sign in with a Claude subscription.

```
/config
```